**How does a client know what my Python MCP tool returns?**

*I'm new to the Model Context Protocol (MCP). My weather tool returns data, but how does the app on the other side know which fields to expect?*

It reads the tool's output schema, a description of the shape of the data the tool returns. In the Python MCP SDK (the weather server tutorial requires 2.4.0 or higher), you write Pydantic `BaseModel` classes and the SDK turns them into output schemas. The tutorial does this with `Alerts` and `Forecast` for its two tools:

```python
class Alerts(BaseModel):
    """Active weather alerts for a US state."""

    alerts: list[Alert] = Field(description="Active alerts, empty if there are none")
```

Here `Alert` is another model, describing one alert. Each `Field(description=...)` explains that field to whoever reads the schema.